The `/output-style` command in Claude Code was deprecated in version 2.1.73, with `/config` named as the command to use instead. The same release changed when the style is determined: output style became fixed at session start. The reason given for fixing it at the start of a session was better prompt caching.

```
/config
```